**Package `__init__.py` files in the Anthropic Python SDK**

A package `__init__.py` in the Anthropic Python SDK imports each public name explicitly, so that the public surface is visible in review. Two forms are in use: listing the name in `__all__`, or re-exporting it like this:

```python
from ._client import Foo as Foo
```

The SDK's CLAUDE.md contributor guide says not to add star imports. It also says to re-export every type that appears in a public signature and to keep internal helpers out of the public package.